Two models share the work inside a real-time sports commentary service: Claude Haiku 5.5 (`claude-haiku-5-5`) sorts incoming match events, and Claude Opus 5.6 (`claude-opus-5-6`) drafts the long post-match analysis. The team copied one set of instructions into both prompts. Now they argue about which writing habits apply everywhere and which depend on the model, with nothing to go on except trial and error.

Anthropic's Prompting best practices guide, part of the Claude Platform docs, addresses both questions. It contains general guidance on prompting Claude, and it also contains guidance specific to particular models.

The team can read the general guidance first and apply it to the instructions that the two prompts share. They can then look through the model-specific guidance for anything relevant to the models they run, and revise the sorting prompt and the analysis prompt separately.